**What comes back when MCP discovery succeeds**

When a Model Context Protocol (MCP) client on version 2026-07-28 calls `server/discover` and the server handles it successfully, the discovery data arrives wrapped in a JSON-RPC response. The data itself, a `DiscoverResult`, sits under `result`, next to `jsonrpc: "2.0"` and an `id`. The wrapper type is called `DiscoverResultResponse`, and its shape is:

```ts
interface DiscoverResultResponse {
  jsonrpc: "2.0";
  id: RequestId;
  result: DiscoverResult;
}
```